**Q: Could I submit the Enterprise Frontier Safeguards application from my individual Claude Platform account, signed in with my personal email, and sort out the company side later?**

That won't work, since individual accounts can't apply. To apply for Enterprise Frontier Safeguards (EFS, in beta) on Claude Platform, you need three things:

- the Organization Admin role in the organization that submits the application
- the Organization Admin role in every organization that is already linked to it in the Verification Portal, Anthropic's site for applying to programs
- a sign-in that uses a work email address on your company's domain

The second item deserves a check before you start, because being an admin of the applying organization alone isn't sufficient when linked organizations exist.